A crossword publisher wants to try its clue-writing prompt against every Claude model it can reach and compare the results. Its C# test harness fetches the model list through the Anthropic C# SDK and loops over `page.Items`, and the developer wonders whether that loop covers everything. It covers only one page: `Items` holds the models of a single page of results.

Walking through all pages takes two steps. Await `client.Models.List()` to get the page object, then call `Paginate()` on it inside `await foreach`:

```csharp
using System;
using Anthropic;

AnthropicClient client = new();

var page = await client.Models.List();
await foreach (var m in page.Paginate())
{
    Console.WriteLine(m);
}
```

The plain `foreach (var m in page.Items)` form remains correct when one page is all the program needs. For a complete sweep like the publisher's, `Paginate()` is the call to use.